Looking for a Haiku model to run a visually built agent turns up `claude-haiku-5-5` and `claude-haiku-4-5-20251001`. A search for Mythos finds `claude-mythos-preview`, `claude-mythos-5`, `claude-mythos-5-1` and `claude-mythos-5-2`, and Fable offers `claude-fable-5`, `claude-fable-5-1` and `claude-fable-5-2`. These nine IDs are among the twenty models supported by the Claude Console agent builder for Claude Managed Agents, which is in beta whichever model is chosen.